A dashboard that Tomasz built for his Managed Agents sessions on the Claude API shows a spinner while the agent's work is being graded. Operators keep asking whether the grading is progressing or has hung, and his fixed timer can't answer them.

Managed Agents emits a signal for this. An outcome evaluation cycle, in which the agent's output is graded against a rubric, begins with a `span.outcome_evaluation_start` event and finishes with `span.outcome_evaluation_end`. Between those two, the session periodically emits `span.outcome_evaluation_ongoing`, a heartbeat whose purpose is to distinguish "evaluation is actively running" from "evaluation is stuck".

Each heartbeat carries `iteration` and `outcome_id`, so Tomasz can tie it to the right cycle, and `processed_at` says when it was emitted. He reads them through the beta List Events endpoint:

```
GET /v1/sessions/{session_id}/events?types[]=span.outcome_evaluation_ongoing&order=desc
```

With `order=desc`, the newest heartbeat comes first.